**Finding out why an overnight run ended**

Every morning Lucía, an operations engineer, checks a nightly job built on an old release of the Claude Agent SDK for TypeScript. Some runs fail with nothing more than "process exited with code 1", and others end early with no hint of the cause.

Two SDK releases made outcomes easier to diagnose. Version 0.2.31 added a `stop_reason` field to both result types, `SDKResultSuccess` and `SDKResultError`, to indicate why the model stopped generating. Lucía can log that field for successful and failed runs alike.

Version 0.2.75 improved the error messages for the case where the Claude Code subprocess returns an error result. From that release, the SDK surfaced the actual error text instead of the generic exit-code message. Upgrading to 0.2.75 or later gives her both improvements.